A developer writing a chess coaching app in Rust wants students to see a short account of how Claude arrived at a move, alongside the move itself. Her current prompt asks for reasoning between homemade markers, which she then splits out by hand.

Extended thinking on the Claude API fits this goal. In the Rust SDK, which is in beta, she calls the `.thinking()` setter on her request params with `ThinkingConfigAdaptive`, the adaptive thinking configuration. Setting its display mode to `ThinkingDisplayMode::Summarized` asks for the thinking in summarized form. Both types live in `anthropic::types::messages`, and accepted settings depend on the model.

```rust
use anthropic::types::messages::{
    MessageCreateParams, MessageParam, ThinkingConfigAdaptive, ThinkingDisplayMode,
};

let client = anthropic::Client::from_env()?;
let params = MessageCreateParams::new(
    "claude-opus-5-6",
    [MessageParam::user("After 1. e4 e5 2. Nf3, what should Black play?")],
    16000,
)
.thinking(ThinkingConfigAdaptive::new().display(ThinkingDisplayMode::Summarized));
let message = client.messages().create(params).await?;
```